Tool search for MCP servers in Claude Code has two provider limits. It isn't supported on Microsoft Foundry deployments hosted on Azure. On Google Cloud (Google managed), it isn't supported on models earlier than Claude Opus 4.5, Claude Sonnet 4.5, and Claude Haiku 4.5. These limits apply to tool search specifically, since MCP servers themselves work on every Claude Code provider.